**`agent.thread_message_received` and `agent.thread_message_sent` (List Events, Amazon Bedrock, beta)**

`agent.thread_message_received` is a delivery event: it is written to the target thread's input stream when an agent-to-agent message arrives. `agent.thread_message_sent` is an observability event, emitted to the sender's output stream when an agent-to-agent message is sent. Both types can appear in the Managed Agents List Events response on Amazon Bedrock, `GET /anthropic/v1/sessions/{session_id}/events`, and both are accepted values of the `types[]` filter.